**Turning an ID from `transcripts` into message content (Python)**

Each flagged message in a Safety Case shows up in the case's `transcripts` list as an `item_id`, for instance `msg_01XFDUDYJgAACzvnptvVoYEL`. Getting from that ID to the message takes three steps in the Anthropic Python SDK: create the client, pass the ID to the beta Safety Cases API, and print the item. The method that does the read is `client.beta.compliance.review.items.retrieve`, and on Claude Platform it uses your `flagged_messages:read` token.

```python
import anthropic

item_id = "msg_01XFDUDYJgAACzvnptvVoYEL"
client = anthropic.Anthropic()
item = client.beta.compliance.review.items.retrieve(item_id)
print(item.to_json())
```